**Zipping calls with results by index gives me off-by-one bugs**

*My audit view lines up the nth server tool call with the nth result inside each Claude API response. It falls apart when my own tool is involved too.*

Position isn't the link; the ID is. A result block's `tool_use_id` equals the `id` of the `server_tool_use` block (the call to an Anthropic-run tool) that it answers.

When one turn mixes a server tool with a client tool that your code runs, the pair is split. Response one holds the call, for example `"id": "srvtoolu_01HxbWnMRmbWyMfUtJKC45rA"`. Response two holds the `web_fetch_tool_result` with that value in `tool_use_id`, and it does not repeat the `server_tool_use` block. Remember unanswered IDs across responses and look results up against them.